One line of output per version, showing the version number and its update time in ATOM format, gives a compact history of a Claude Managed Agents agent. The number is read from `$version->version` and the time from `$version->updatedAt->format(DateTimeInterface::ATOM)`. To visit all versions, the Anthropic PHP SDK (1.0.0 or later) lists them by agent ID with `$client->beta->agents->versions->list()` and iterates the result with `pagingEachItem()`.

```php
$versions = $client->beta->agents->versions->list($agent->id);

foreach ($versions->pagingEachItem() as $version) {
    echo $version->version . ' ' . $version->updatedAt->format(DateTimeInterface::ATOM) . "\n";
}
```